**Q: All my booted iOS simulators are taken by other sessions. How many more will Claude Code Desktop start?**

A: That depends on your Mac's memory. When other sessions are using every running simulator, a limit of about one running simulator per 8 GB of memory decides what happens. A simulator with some iOS services turned off, which the desktop app can do to save memory, counts as half a simulator. While you're below the limit, Claude boots another simulator.

The iOS Simulator pane is in public beta in Claude Code Desktop on macOS, on Pro, Max, Ultra, Team, and Enterprise plans. Enterprise organizations with a HIPAA configuration enabled and users of third-party providers don't have it.